**The channels notice on the Claude Code startup screen**

The channels notice appears on the startup screen when Claude Code is launched with `--channels`, the flag that enables research preview channels for a session. It states that messages from the plugin you named, for example `plugin:fakechat@claude-plugins-official`, inject directly in this session. Below the notice, a warning line shows up in two cases: the plugin isn't installed, or it isn't on the approved allowlist. The warning names the problem.